A data scientist in an oncology group wants a Python script that asks Claude for recent gene editing papers, so that she can run it whenever the lab meeting approaches.

The Anthropic Python SDK does this with the Messages API's MCP connector, which attaches the PubMed MCP server to a request. The call goes through `client.beta.messages.create` with a beta flag, and it requires an Anthropic API key:

```python
import anthropic

client = anthropic.Anthropic()

response = client.beta.messages.create(
    model="claude-sonnet-5-5",
    max_tokens=4096,
    messages=[{"role": "user", "content": "Find recent papers on CRISPR gene editing in cancer treatment"}],
    mcp_servers=[{"type": "url", "url": "https://pubmed.mcp.claude.com/mcp", "name": "pubmed"}],
    tools=[{"type": "mcp_toolset", "mcp_server_name": "pubmed"}],
    betas=["mcp-client-2025-11-20"]
)
```

The `mcp_servers` entry gives the server's URL and names it `pubmed`. The `mcp_toolset` entry in `tools` refers to that same name through `mcp_server_name`. The `betas` list carries `mcp-client-2025-11-20`, the value of the required beta header.